Wei maintains a warranty-claims service. Every request to Claude carries the same rulebook followed by details that differ per customer, and he wants the rulebook to stay cheap even as the customer details change.

Prompt caching on the Claude API offers two ways to place a breakpoint, the marker that ends the reusable prefix. Auto caching, enabled by passing `cache_control={"type": "ephemeral"}` at the top level of the request, gives a single breakpoint that slides forward as the conversation grows. Explicit breakpoints let the developer place up to four `cache_control` markers by hand.

Explicit breakpoints suit Wei's case because the layers of his prefix change at different rates. With a marker on the rulebook block, that upstream tier keeps hitting the cache even when the downstream tier, the per-customer context, is new on each request.